Receiving more rows than expected from a Claude usage or cost query usually has a simple cause: automatic pagination. While a program reads through the results, the SDK and the `ant` CLI keep requesting the next page until none remain. Passing `limit=10` therefore means ten rows per page rather than ten rows overall. In the beta Usage and Cost Analytics API, `limit` is only a page size setting for these tools.